A quality assurance lead at a commercial insurer is asked how an automated review knows it is finished. She worries about cases that close with a missing number or an unsaved letter.

The Prior Authorization Review skill in Anthropic's anthropics/healthcare GitHub repository addresses this with a checklist. Before Subskill 2 (Decision & Notification), the stage that produces the decision and provider letter, completes, seven quality checks apply:

- The final decision is determined.
- An authorization number is generated, if approved.
- Denial reasons are documented, if denied.
- Documentation requests are specific, if pended (left pending while more documents are requested).
- The provider letter is generated.
- The decision file is created.
- All files are written successfully.

Three of the items depend on the outcome, so only the matching one applies to a given case. The other four apply to every request she examines.